**Letting developers install add-ons from a chosen catalog**

A data engineer tries to install a Claude Code plugin from a catalog her team maintains and finds she cannot. Her administrator would like to open that one catalog without opening everything.

In Claude for Government, **Plugin sources**, in the **Claude Code** category of the **Config** page, controls which marketplaces (the catalogs plugins are installed from) members can use. It has three choices:

- **None**, the default, which is why the install failed.
- **Approved sources only**, paired with an **Approved plugin sources** list.
- **Any source**, paired with a **Blocked plugin sources** list.

The administrator picks **Approved sources only** and adds the team's marketplace to the approved list. While Claude Code is in early access, the category appears only once the agency has access.